**Worked example: a small demand that stays out of the matter log**

Suppose an in-house lawyer runs `/demand-draft`, the demand letter skill in the litigation-legal plugin of Anthropic's claude-for-legal repository, on a finished intake. The intake supplies one legal authority, and the letter needs two.

*Citations.* Under the skill's rules, the authority the lawyer supplied goes into the draft. The second spot keeps its `[CITE:___]` placeholder, since the skill does not research citations and treats invented ones as malpractice exposure.

*Materiality.* The skill's heuristic suggests whether the demand deserves a tracked matter. It checks three conditions against this example:

- **Type.** The demand is none of `cease-desist`, `breach-cure`, `employment-separation` or `preservation`, so this condition is not met.
- **Amount.** The desired outcome is worth less in dollars than the medium-severity band in the plugin's `CLAUDE.md`, so this one is not met either.
- **Counterparty.** The landscape, which is the plugin's record of the dispute environment, does not show the recipient as a customer, competitor or frequent adversary.

With no condition satisfied, the default is no. Had just one been true, for instance a recipient who was a competitor, the default would have flipped to yes.

*Outcome.* The lawyer declines to create a matter. The skill tells Claude to update the intake:

```
status: drafted
```

That value becomes `sent` later, once the lawyer confirms. The record for this demand lives only in `~/.claude/plugins/config/claude-for-legal/litigation-legal/demand-letters/`.